**Why repository IDs are quoted in a federation rule**

The values `"123456789"` and `"987654321"` look like numbers, yet a Claude API federation rule (a rule that binds an external OIDC identity to Anthropic) carries them inside quotation marks, as in `"repository_id": "123456789"` and `"repository_owner_id": "987654321"`. The quoting follows from the field that holds them: it is a map of strings that works on string-valued JWT claims only, leaving non-string claims to a CEL expression in `condition`. That field is `claims`, inside the `match` object of a Create Federation Rule request.